Monday morning, the help desk at a game studio gets five tickets saying only "Claude Code won't start." Aiko, the technician on duty, has been asking each person for screenshots.

The studio already exports OpenTelemetry data, so she can look up `claude_code.managed_settings_resolved` events (Claude Code v2.1.274 or later) whose trigger is `refused`. Only those events carry `error.type`, the reason Claude Code stopped the session. Its values include:

- `"helper_failed"`: a policy helper run failed.
- `"consent_rejected"`: the user declined the security approval dialog for server-managed settings.
- `"force_refresh_failed"`: the settings fetch required by `forceRemoteSettingsRefresh` failed.
- `"gateway_rejected"`: a Claude apps gateway returned HTTP 403 to the managed settings load.
- `"_OTHER"`: a cause without its own value, such as a gateway settings load failing differently.

Refusals in interactive sessions in untrusted folders aren't exported, so some tickets may have no matching event.